Ben Smith, VP of Engineering at the cybersecurity company Stairwell, named the company's main difficulty in Anthropic's Stairwell case study: "Our number one problem is simplifying and summarizing complex data." The case study gives context for his remark by noting that security teams can collect vast amounts of data about potential threats but struggle to quickly identify the most critical issues and act on them.